Authenticating a Rust program to Claude in Microsoft Foundry through Microsoft Entra ID takes three extra crates, installed with `cargo add anyhow azure_core azure_identity`. They come on top of the base setup that applies whichever authentication method is used. That base includes `tokio`, added with `cargo add tokio --features macros,rt-multi-thread`, and the `anthropic` crate with its Foundry support switched on by the `foundry` feature:

```bash
cargo add anthropic --features foundry
```